**A checklist for an unreachable website**

When an agent cannot get content from a site through its web tools, there are three places to look in Claude Managed Agents (beta header `managed-agents-2026-04-01`). First, the organization may have disabled the tool or restricted domains, which is done on the Claude Console's Capabilities page. Second, the session may run in a cloud environment with `limited` networking whose `allowed_hosts` leaves the host out; other networking setups skip this check. Third, the agent's own `web_search` or `web_fetch` entry may exclude the site through `allowed_domains` or `blocked_domains`.